**Session stream vs. thread stream in Claude Managed Agents: same URL pattern?**

They differ by one path segment. In Claude Managed Agents (beta), the session-level stream ends in `/events/stream`, whereas the stream for a single thread (one subagent's event stream in a multiagent session) ends in `/threads/{thread_id}/stream`, with no `events` segment:

```http
GET /v1/sessions/{session_id}/events/stream
GET /v1/sessions/{session_id}/threads/{thread_id}/stream
```

Both deliver server-sent events (SSE). The SDK naming is more symmetrical than the URLs: Python and TypeScript use `client.beta.sessions.events.stream` for the session and `client.beta.sessions.threads.events.stream` for the thread. The thread method has `events` in its name although the REST path does not, so take care when porting SDK code to raw HTTP. Raw requests also need `anthropic-beta: managed-agents-2026-04-01`.